Section 6.1.1, Study Intervention Description, of the FDA Clinical Protocol Template in the anthropics/healthcare clinical-trial-protocol skill asks writers to describe the study intervention(s) and the control product. It lists where product information can usually be obtained:

- the Investigator's Brochure (IB) for an investigational drug or biologic
- the package insert for a licensed or approved drug or biologic, or device labeling for a licensed device
- proposed labeling and/or the material safety data sheet (MSDS) for an investigational device
- final labeling for a marketed device